**`user_profile_id` and `workspace_id` grouping in Get Cost By Dimension**

`user_profile_id` and `workspace_id` are two of the `group_by[]` dimensions on the Claude API's beta Get Cost By Dimension endpoint, `GET /v1/organizations/analytics/cost`. Each splits USD cost into per-profile or per-workspace rows. Their companion filters, `user_profile_ids[]` and `workspace_ids[]`, take up to 100 tagged IDs apiece: `uprof_...` for user profiles and `wrkspc_...` for workspaces. Calls need an API key with the `read:analytics` scope or an Admin API key, and organizations with HIPAA readiness enabled get a 400 error.

```http
GET /v1/organizations/analytics/cost?starting_at=2026-09-01T00:00:00Z&group_by[]=workspace_id&group_by[]=user_profile_id
anthropic-beta: analytics-usage-cost-2026-08-24
```